Finishing the async tool call is not enough to free the old messages you kept for it in a Claude API conversation that uses threshold compaction (beta). They stay until the API writes another summary at a moment when no call is running. Then all messages ahead of that newer `compaction` block can be removed. If the newer block has no summary, or some call was running at it, keep waiting. Removal also reverses any `tool_addition` or `tool_removal` block found in the deleted messages.